`tool_use` and `pause_turn` are the two `stop_reason` values to get past before adding new input when a server tool call is waiting in the Claude Messages API. The first means a client tool needs running, and the second means a server-tool loop hit its iteration limit. Keep continuing until a response shows neither, then append the input to the same list, as in Python:

```python
if response.stop_reason not in ("tool_use", "pause_turn"):
    messages.append({"role": "assistant", "content": response.content})
    messages.append({"role": "user", "content": "Summarize the article"})
```